**Overriding tracing for one JVM**

*On-call engineer:* Several Java processes on a host inherit the same environment variables for Anthropic SDK tracing. Is there a setting that beats those variables for just one process, without a code change?

Yes: use a JVM system property. When a system property and an environment variable both configure OpenTelemetry tracing in the Anthropic Java SDK, the system property takes precedence. Three properties are available:

- `anthropic.openTelemetry`
- `anthropic.openTelemetryTracesContentMode`
- `anthropic.openTelemetryTracesMaxContentBytes`

The same rule matters in reverse when debugging. If an edited environment variable seems to have no effect, check whether one of these properties is set on that JVM. Also confirm that the client is built with `fromEnv()`, because only such a client reads the environment variables.